**Did Claude Fable 5.2 make Fable 5 and Mythos 5 obsolete?**

*Now that `claude-fable-5-2` exists, I figure the older Fable and Mythos IDs are deprecated. True?*

No. All six of these IDs are Active, Anthropic's label for a fully supported and recommended model. Their tentative retirement dates on Anthropic-operated platforms come in pairs:

| Models | Retirement not sooner than |
| --- | --- |
| `claude-fable-5-2`, `claude-mythos-5-2` | November 9, 2027 |
| `claude-fable-5-1`, `claude-mythos-5-1` | September 1, 2027 |
| `claude-fable-5`, `claude-mythos-5` | June 9, 2027 |

Each date is the earliest point of retirement, and none of the six has a deprecation date. The one you may be thinking of is `claude-mythos-preview`, which was deprecated on June 9, 2026. Partner-operated platforms such as Amazon Bedrock set their own schedules.